The scope `read:compliance_user_data` can, in some organizations on Claude Platform, let a key read the flagged messages that belong to Safety Cases, the cases Anthropic sends for review and exposes through the beta Safety Cases API. Keys with `read:org_audit` have the same ability in some organizations. The reach can extend past a single organization: some of these keys read flagged messages from every organization under their parent organization.